A tester at a software company types a deliberately forbidden phrase into claude.ai. The company's screening service blocks it, yet the message is still visible in the conversation, and the tester files a bug.

This is expected behavior for Inference hooks, the Claude Enterprise feature that sends governed prompts to an organization's AI security server for an allow or deny verdict. Two kinds of storage are involved. The Inference hooks system keeps no copy of its own of prompt or response content. It stores only the hook configuration and metadata about hook activity, such as verdicts, timestamps and request identifiers.

The Claude product is separate. It stores prompts and responses under its own data retention rules, whether or not hooks are on. A deny stops the message from reaching the model, but a message that a hook blocks on claude.ai stays in the conversation.